`client.messages.create`, followed by a loop over `message.content`, is the basic send-and-print pattern of the Anthropic Ruby SDK. The call takes a model, here Claude Opus 5.6 written as a Symbol, a `max_tokens` value and an array of messages. The loop prints only the blocks whose type is `:text`.

```ruby
message = client.messages.create(
  model: :"claude-opus-5-6",
  max_tokens: 16000,
  messages: [{ role: "user", content: "What is the capital of France?" }]
)
message.content.each { |block| puts block.text if block.type == :text }
```

The variable `client` is an `Anthropic::Client` instance.